# Limits on reading images in Claude Code

128MB is the size limit for a file that Claude Code reads as an image. Pipes and devices are also excluded from image reading. Each case has its own tool error:

```
File is too large to read as an image (the limit is 128MB)
Cannot read this as an image: <path> is a pipe or a device
```

The first line reports an oversized file, and the second names the pipe or device that couldn't be read.